**HIPAA status of Managed Agents sub-features**

HIPAA eligibility does not extend to Claude Managed Agents (beta). The status is "not eligible," and it applies to all Managed Agents sub-features. Session budgets, the hard US-dollar spend caps that the platform enforces on a single session, are one such sub-feature, so they are not eligible for HIPAA either.